A developer on a spreadsheet-analysis agent removed a timestamp from the system prompt, replayed the saved test conversations against Claude Fable 5.1 on the Claude API, and saw exactly the same breaks and drop count. He is about to undo the commit.

He should hold off. With preserved thinking, any edit to earlier history invalidates the `thinking` blocks after it, so the count of dropped blocks cannot move while any edit remains on the first-break pair, the two requests where the conversation first diverged. A replay probe run after a single correct fix shows the same breaks. The evidence for his fix is the output of `prefix_diff.py` on that pair, which prints one attribution line per edit: his line should be gone. The probe's end-to-end re-measure is useful only once every line on the pair has been cleared.